# Worked example: keeping a Claude Code session moving

Priya asks Claude Code to start her development server in the background and then refactor a form component. The server launches asynchronously and a unique background task ID comes back immediately. Its output goes to a file, which Claude can retrieve with the Read tool.

While Claude is refactoring, she highlights a function in her connected IDE, types "rename this too" and presses `Enter`. The turn is not interrupted. Claude Code queues the message and lists it in the conversation until it is sent. The text is gray, as sent and queued messages are until Claude starts responding to them. She then clicks elsewhere in the editor, which does no harm: the queued message keeps the selection she had when she pressed `Enter`.

Next she wants a directory listing through shell mode, where a `!` prefix runs a command directly. She types `! ls -la ./src/`, and because the token contains a forward slash, a dropdown of matching files and directories appears. `Tab` accepts one; on Windows she would also use forward slashes. For a test run she types `! npm` and presses `Tab`, which completes from her earlier `!` commands in this project. Claude is still busy, so both commands queue, as most commands would. A command such as `/status` would have run as soon as she sent it.

At lunch she backgrounds the session, so the server keeps running in the background session. Exiting would have cleaned it up. On her Mac, that cleanup, like a stop from `/tasks`, also ends processes that detached under `setsid` or `timeout`.